To load the most recent version of a user-defined skill into a container with the Claude Messages API, describe the skill as an object with `"type": "custom"`, its `skill_id`, and `"version": "latest"`. A built-in skill uses `"type": "anthropic"` instead. The ID below is a placeholder:

```json
{"type": "custom", "skill_id": "YOUR_SKILL_ID", "version": "latest"}
```

Both `skill_id` and `version` must be between 1 and 64 characters, and only `version` can be omitted. Such objects are the entries of the `skills` array inside the `container` parameter.